Importing 972 guests from an attached CSV file into a Leadership Summit event is the first step of a sample request to Claude. The same request then asks that everyone on Acme's executive team be tagged as VIP and placed at the head table. This example of guest list management comes from the Claude marketplace listing for the RSVPify connector.